`build-zoom-virtual-agent` is the skill in the partner-built Zoom plugin for Claude (in anthropics/knowledge-work-plugins on GitHub) that provides background reference for Zoom Virtual Agent. Its coverage spans four areas. The first is web campaign/chat embeds. The second is Android WebView wrappers, and the third is iOS WKWebView wrappers. The fourth is knowledge-base sync together with custom API ingestion.